**Q: I'm new to this. Where does Claude for Desktop keep its list of MCP servers? I looked around my machine and found nothing.**

Claude for Desktop is configured for Model Context Protocol (MCP) servers through a file named `claude_desktop_config.json`. Its location depends on the operating system:

- macOS: `~/Library/Application Support/Claude/claude_desktop_config.json`
- Linux: `~/.config/Claude/claude_desktop_config.json`
- Windows: `$env:AppData\Claude\claude_desktop_config.json`

The file may not exist yet. In that case, create it yourself at the path for your system. Any text editor works. With VS Code installed, these commands open it:

```bash
# macOS
code ~/Library/Application\ Support/Claude/claude_desktop_config.json

# Linux
code ~/.config/Claude/claude_desktop_config.json
```

```powershell
# Windows
code $env:AppData\Claude\claude_desktop_config.json
```

Your servers then go under the file's `mcpServers` key.